While writing up her thesis, a neuroscience PhD student cannot reconstruct how a cleaned dataset became Figure 3. Her scripts, database searches and notes sit in different places, and she wants one tool that follows the whole chain next time.

Anthropic describes Claude Science as a workbench for rigorous scientific research. According to Anthropic, it runs analyses, searches databases, and traces steps from data wrangling to publication, so that researchers can spend more time on science. The tracing is the part that addresses her problem.

She can get access through her lab. Claude Science is included in both Standard and Premium seats of the Claude Team plan for scientists. Her principal investigator applies, gets verified, and then adds her to a seat. Standard seats are $0 per month under 12-month promotional pricing with limited availability.